**Reconciling local records after an unfinished revocation**

An app that marks connections as ended only from a revocation response can miss some in the Claude Platform OAuth beta. The gap opens when a first call ends several connections and then fails to finish. Those connections are gone for good, since nothing is rolled back. Retrying completes the remainder, yet the `revoked_connection_ids` list in the retry's reply omits the ones that the first call ended. The status that signals this partial outcome is HTTP `503` from `https://auth.claude.com/v1/oauth/revoke`.